**Telling apart the reasons a plugin version will not go live**

When a promotion or rollback is refused in the Claude Enterprise Plugins API, the fix depends on the cause. With content scanning on, a version that members cannot be served gives `409 scan_pending` or `400 scan_failed`. Overlap with a running upload or another version switch gives a bare `409` lacking `error_code`, and a short retry is the remedy. For a library-marketplace plugin, a skill name now used by an organization skill gives `409 skill_name_taken`. Remove that organization skill in claude.ai, upload a renamed skill, or serve another version. All come from `POST /v1/organizations/plugins/{plugin_id}`.